**Postmortem of a hypothetical incident: Claude attached to a stranger's account**

*Summary.* A note-taking site offered Sign in with Claude (beta) as an extra login for existing users. One user followed an emailed sign-in link that logged their browser in to an attacker's account. They then clicked "Add Claude", approved, and from then on each sign-in with Claude took them to the attacker's account.

*What went wrong*

- The page never said which account would be linked, so the user had no cue that it was the wrong one.
- A plain link started the flow, with no protection against cross-site request forgery (CSRF).
- The review also found that the callback handler traded the authorization code for an ID token without looking again at who was logged in.

*Corrections*

1. The starting form now displays the account's verified email address, and other sites aren't permitted to load it in a frame.
2. The link became a `POST` form under the site's CSRF protection, with a token bound to the session.
3. The form's response redirects with 303. A 302 is equally acceptable. A 307 isn't, because it passes the form's contents along.
4. The site's Content Security Policy has a `form-action` directive, so `https://auth.claude.com` was added to it. A policy without that directive needs no such change.
5. Ahead of the code exchange (Step 3 of the flow), the handler compares the account stored when the flow began with the account in this browser's session. When the two differ, or nobody is logged in, the code goes unexchanged and the browser is sent to an error page.